**Q: Hi, I'm new to Claude admin work. My manager wants to know how many messages each teammate sends on claude.ai per day, and how often they use extended thinking. Where would I find that?**

Look at `chat_metrics` (type `AnalyticsChatMetrics`) in the response of `GET /v1/organizations/analytics/users`. That object describes one user's claude.ai activity on a given day. The `message_count` field is the number of messages sent, and `thinking_message_count` is the number of messages that used extended thinking.

Two related counters live in the same object. `shared_conversations_viewed_count` tells you how many times the user opened a shared conversation in a project, and `connectors_used_count` is the number of MCP connector invocations. Your organization must be on a Claude Enterprise plan, and your API key needs the `read:analytics` scope.